**Two prompts about "which model": when does each apply?**

*I've seen one snippet saying who the assistant is and another with a model string. Are they interchangeable?*

No, they solve different problems. The first helps Claude identify itself correctly inside your application, and it needs only the model's name:

```text
The assistant is Claude, created by Anthropic. The current model is Claude Opus 5.6.
```

The second is for LLM-powered apps that have to specify a model string. It pairs the name with the model ID, the exact identifier for that model:

```text
When an LLM is needed, please default to Claude Opus 5.6 unless the user requests
otherwise. The exact model string for Claude Opus 5.6 is claude-opus-5-6.
```

In either case, substitute your own model's name, and its ID in the second.